The maintainer of a public library's events site works in Ruby and has a tool class that receives full program descriptions from Claude. She has seen JSON examples that make tool input stream immediately and wonders where the switch lives in her SDK.

That switch is eager input streaming, which removes the Claude API's buffering of a user-defined tool's input on streamed requests. In the Go, Java, Ruby, C# and PHP SDKs, it is a field on the tool param type. Its spelling follows the language: `EagerInputStreaming`, `.eagerInputStreaming(true)`, `'eagerInputStreaming' => true` or `eager_input_streaming:`.

Her tool is a Ruby `BaseTool` subclass for the Tool Runner (beta), so she sets it inside the class:

```ruby
tool_options eager_input_streaming: true
```

Ruby's `BaseTool` lets a missing required field through. She therefore validates the input inside `run`, or leaves the option off for that tool.